An inventory clerk hands over an export in which one quantity cannot be read, and the totals suggest some records need correcting. He has two questions about the Claude for Manufacturing plugin from Anthropic's `claude-plugins-official` repository: will the unreadable value be filled in, and will the records be changed?

The shared file `computed-figures.md`, which requires reported numbers to be computed by code, states that it leaves the plugin's other rules unchanged on both points. A figure that cannot be read is still reported unreadable. The figures block, the code-produced table with one row per figure, carries that row with the reason and never a guess. On the second point the file says, "Computing a figure is not applying a fix." Anything that changes data still needs the user's approval, so a correction waits for the clerk's yes.